# Three settings that decide the fate of a project's MCP servers in Claude Code

A project can define MCP (Model Context Protocol) servers in a `.mcp.json` file. With no settings in place, an interactive terminal session of Claude Code asks you to approve each pending server from that file. Some other kinds of session connect such a server without asking. Three settings keys let you answer ahead of time.

`enabledMcpjsonServers` approves servers by name. Its value is an array of strings, spelled as the names appear in `.mcp.json`, and Claude Code connects the listed servers without asking.

`enableAllProjectMcpServers` is a Boolean. Setting it to `true` approves every server in project `.mcp.json` files with no prompt. Setting it to `false` brings the same prompting as leaving it unset.

`disabledMcpjsonServers` works in the opposite direction. It is also an array of server names, and a session skips a listed server without asking whenever the name appears in any settings file that the session loads. That file can be user, project, local or managed settings.

All three keys are unset by default. When they disagree, rejection wins over both kinds of approval:

```json
{
  "enableAllProjectMcpServers": true,
  "enabledMcpjsonServers": ["memory", "filesystem"],
  "disabledMcpjsonServers": ["filesystem"]
}
```

Here `filesystem` is approved twice, once by the blanket switch and once by name, yet it stays rejected. The `memory` server and any other server in the project's `.mcp.json` are approved.

The two approval keys carry a condition about folder trust. Until you accept a folder's trust dialog, Claude Code ignores them in the shared project file `.claude/settings.json`, and honors them from user settings, managed settings and the `--settings` flag.